# Listing the credentials in a vault with the Claude API

A vault in the Claude API holds credentials, and List Credentials is the beta endpoint that reports which ones a given vault contains. It is a read request, `GET /v1/vaults/{vault_id}/credentials`, scoped to a single vault. The string in the `vault_id` position of the path identifies that vault.

The response has two top-level fields. The first, `data`, is an array of `BetaManagedAgentsCredential` objects. It holds only the credentials on the current page, with the newest at the front. The second, `next_page`, is a pagination token for the following page, and it is null once no results remain.

Anthropic's example of a successful (200) response looks like this:

```json
{
  "data": [
    {
      "id": "vcrd_011CZkZEMt8gZan2iYPQfSkw",
      "archived_at": null,
      "auth": {
        "mcp_server_url": "https://example-server.modelcontextprotocol.io/sse",
        "type": "static_bearer"
      },
      "created_at": "2026-03-15T10:00:00Z",
      "metadata": {
        "environment": "production"
      },
      "type": "vault_credential",
      "updated_at": "2026-03-15T10:00:00Z",
      "vault_id": "vlt_011CZkZDLs7fYzm1hXNPeRjv",
      "display_name": "Example credential"
    }
  ],
  "next_page": "page_MjAyNS0wNS0xNFQwMDowMDowMFo="
}
```

Two identifiers appear in the object: `id` names the credential and `vault_id` names its vault. The example also carries a `display_name`, a `metadata` object (`{"environment": "production"}`), the timestamps `created_at` and `updated_at`, and an `archived_at` field that is null.

The key `type` occurs at two levels, and the two are easy to confuse. At the top of the credential its value is `"vault_credential"`. Inside the nested `auth` object its value is `"static_bearer"`, and it sits beside `mcp_server_url`, which holds the MCP server address `https://example-server.modelcontextprotocol.io/sse`.